**Reusing a teammate's policy for a low-code workflow**

A bike rental shop's developer connects a low-code automation tool to Claude Platform on AWS to draft replies to booking emails. The tool sends an API key and doesn't sign requests with SigV4, the AWS signing scheme. She copies the IAM policy from a teammate's SigV4-based service and needs to know what to change.

API key authentication requires one more action: `aws-external-anthropic:CallWithBearerToken`. It is a route-less authentication-layer action and does not bind to a workspace ARN, so it can't go in the workspace-scoped statement. It belongs in an Allow statement with `"Resource": "*"`, such as the one holding `ListWorkspaces`:

```json
{
  "Effect": "Allow",
  "Action": [
    "aws-external-anthropic:ListWorkspaces",
    "aws-external-anthropic:CallWithBearerToken",
    "sts:TagGetWebIdentityToken"
  ],
  "Resource": "*"
}
```

The rest of the copied policy stays, including `aws-external-anthropic:CreateInference` and `sts:GetWebIdentityToken`. API key callers need both STS actions too.